An agent working in `/workspace` of a self-hosted Claude Managed Agents sandbox cannot open `/data/exports` with `read` or search it with `grep`, yet the path check does not apply to a `bash` command aimed at the same folder. The difference comes from `AgentToolContext`, whose path confinement covers only `read`, `write`, `edit`, `glob` and `grep`. Passing `unrestricted_paths` is no fix, because that old option is rejected and raises. The file tools gain access once `/data/exports` is added to `allowed_roots` (`allowedRoots` / `AllowedRoots`).